Assistant prefill, a request whose `messages` end on an assistant turn, returns a Claude API 400 on Claude Haiku 5.5. The replacement is to end `messages` with a user turn and use structured outputs. Two more habits carried over from Claude Haiku 4.5 fail with the same status. Non-default sampling parameters have to be removed, and `budget_tokens` gives way to adaptive thinking with an effort level:

```json
{"thinking": {"type": "adaptive"}, "output_config": {"effort": "medium"}}
```